**Q: When ticket-deflector drafts a refusal, I understand the owner is told what the decision rests on and gets a chance to overrule it. Is that right?**

That's right. In the refund-denial example for the ticket-deflector skill in Anthropic's Small Business plugin, the draft shown to the business owner ends with a note that names the policy behind the decline, names the help-centre article behind the alternative remedy, and offers to redraft if the owner wants an exception. The sample note reads: "Refund declined per the 60-day policy. Warranty claim offered per the appliance warranty article. If you want to make an exception for her, tell me and I'll redraft." The owner reads this before approving the reply.